**My project pulls code from two sibling folders. Can Claude Code work in those too, and will it pick up the `.claude/` setup inside them?**

It can work in them. Start Claude Code with `--add-dir` and list the folders:

```bash
claude --add-dir ../apps ../lib
```

Each path becomes an additional working directory where Claude can read and edit files. Claude Code checks that every path exists and is a directory.

The answer to your second question is mostly no. `--add-dir` grants file access, and Claude Code doesn't discover most of the `.claude/` configuration kept in those added directories, so don't count on the folders' setup carrying over. Location matters as well: most network paths, such as `\\server\share`, can't be added this way.